Bash and crop tools have a specific role in the vision abilities of Claude Fable 5. The model is trained to use them when an image is hard to work with as supplied, namely when it is flipped, blurry, or noisy. This trained tool use is part of the vision improvements that Claude Fable 5 shows in comparison with Claude Opus 4.8.